**`RedisSessionStore` (`redis_session_store.py`)**

`RedisSessionStore`, defined in `redis_session_store.py`, is the reference Redis adapter for `SessionStore`, the Claude Agent SDK for Python's protocol for storing session transcripts. It is backed by the `redis.asyncio` client from `redis-py`. The adapter is example code: it is not packaged with the SDK or maintained for production, so you copy the file into your project. The Redis client library is installed next to the SDK:

```bash
pip install claude-agent-sdk redis
```